**A registered marketplace stops loading because its name spells a reserved one**

If a Claude Code plugin marketplace was registered as, say, `claude.code.plugins`, which is another spelling of the reserved name `claude-code-plugins`, its entry no longer loads. You'll see a warning that the entry is ignored whenever you use `/plugin`, `claude plugin install` or `claude plugin update`. There are two ways to clear it. One is the command printed in the warning, here `claude plugin marketplace remove claude.code.plugins`. The other is removing the entry from the file that holds it, `~/.claude/plugins/known_marketplaces.json`.